**Q: Activation of our External Storage failed and the HTTP status alone doesn't tell me much. Where in the Claude API's reply is the actual reason?**

Look in the response body at `error.details.error_code`. That field holds the error codes specific to the beta Activate External Storage method (`POST /v1/organizations/external_storage/{external_storage_id}/activate`), such as `storage_verification_failed` or `grant_required`. Reading it matters because six different codes share HTTP status 400, so the status cannot tell them apart.

Your handling shouldn't stop at those method-specific codes, though. Like any Claude API method, Activate External Storage can also return the API's general HTTP errors, so keep a fallback branch for failures that match none of the activation codes.